Mei, a founder who runs her own sales calls, is tired of being asked for meeting details each time she prepares. She wants her plugin to read her schedule and is unsure how many steps that takes.

For the Common Room plugin in the anthropics/knowledge-work-plugins repository, connecting a calendar takes two steps on her side:

1. Install a compatible calendar MCP server.
2. Ensure that the server is authenticated.

After that, the plugin automatically detects the calendar and uses it when it is available. The connected tool fills the `~~calendar` placeholder, which plugin files use for whichever calendar the user connects. Google Calendar (via MCP) is the included server, and Outlook / Microsoft 365 Calendar is another option. Mei was being asked for details because the call-prep and weekly-prep-brief skills fall back to manual questions when no calendar is connected.